# How Claude Desktop continues an interrupted turn in an SSH remote session

In a Claude Desktop SSH remote session, the Claude Code engine runs on the host. A turn is Claude's work until it finishes responding. If the engine ends in the middle of a turn, Claude Desktop can start a fresh engine and tell Claude to go on, whether or not anyone is at the device. Three situations can lead to this.

**The app stayed open.** A host restart is one example. From version 2.42304.0, Claude Desktop can continue the turn, but it doesn't first look for commands that the old engine left running. It stops after three continues or 24 hours.

**The managed configuration changed.** Claude Desktop can replace an engine that it can't rejoin, even mid-turn. Version 5.11492.0 or later can then continue the turn, even if the user quit the app earlier and doesn't reopen the session.

**The app launched after something other than an ordinary quit by the user**, such as a crash or an update. This case covers Linux hosts and needs version 6.6395.0 or later. Nobody has to open the session, but several conditions must all hold, including these:

* Claude Desktop confirms that the old engine has ended and finds nothing it started still running on the host.
* The session wasn't started by the host's launcher.
* Less than 24 hours have passed since the turn first stopped, and it has been continued fewer than three times.

A continued turn keeps the session's permission mode, as far as the managed configuration still allows it. In auto mode or bypass permissions mode, Claude can therefore run commands and call tools without asking. Administrators limit what runs unasked with the `disableBypassPermissionsMode` and `autoModeEnabled` keys.